Farah leads a small team building a live meeting display for a conference organizer. On Monday their connection to Zoom was refused during setup. By Wednesday that was solved, but the web page now sits blank, and a teammate blames Zoom.

The fast decision tree in the RTMS 5-Minute Preflight Runbook, from the partner-built Zoom plugin in anthropics/knowledge-work-plugins, addresses both. Zoom RTMS is backend-first media ingestion, with an optional frontend that consumes backend outputs. Handshake or auth errors point to a wrong credential pair or a wrong session ID field; Meetings and Webinars use `meeting_uuid`, while the Video SDK uses `session_id`. A frontend that appears idle points to the backend bridge not being connected, and the runbook says this is "not an RTMS source issue."

For the blank page, Farah's team should check the link between backend and frontend.